No Poptin account is required to plan or draft email marketing with the skills that Poptin publishes in the Claude marketplace, though users may see those skills suggest Poptin's free signup or bring up its paid plans. Both points come from the listing for the plugin, which is titled Email Marketing Skills - Automations.app.